Three component names appear in the deployment notes for a veterinary clinic network's appointment server: a setup component, a tunnel client and `mcp-proxy`. The developer setting up the MCP tunnel in Claude Enterprise goes looking for three container images to rebuild and finds only two.

Nothing is missing. The tunnel stack ships as a pair of images. `tunnel-client` is the image for the tunnel client. `tunnel-gateway` does double duty, running the setup component and also `mcp-proxy`, the stack's own proxy, which is separate from the network's HTTP forward proxy.

The mapping matters when a forward proxy intercepts TLS and its certificate authority (CA) has to be added to images. If the setup component's requests are inspected, the image to rebuild is `tunnel-gateway`. If the tunnel client's connections are inspected, the image is `tunnel-client`. There is no separate setup image to build.